**Q: Server discovery, registry schema: Progressive Disclosure WG or somewhere else?**

Somewhere else. Decisions about discovering Model Context Protocol servers and about the registry schema belong to the Registry WG (WG stands for working group). The Skills Over MCP WG contributes requirements on skill distribution to that work. The MCP Progressive Disclosure Working Group deals with organizing primitives, meaning Tools, Resources, Prompts and Tasks, and it treats the organization of MCP servers themselves as beyond its scope. If your idea concerns how clients find servers or what a registry entry should look like, take it to the Registry WG.